Priya runs the platform team at a freight company. Every engineer's Claude Code behaves a little differently, because add-ons arrive from public catalogs, command-line flags, home folders and personal accounts. She wants one place to decide which sources count.

That place is Claude Code managed settings, which the platform or IT admin owns instead of individual engineers. Four keys there control where skills, agents and plugins come from:

```json
{
  "strictKnownMarketplaces": [
    { "source": "github", "repo": "example-corp/approved-plugins" }
  ],
  "disableSideloadFlags": true,
  "strictPluginOnlyCustomization": ["skills", "agents"],
  "syncClaudeAiPlugins": false
}
```

`strictKnownMarketplaces` controls which plugins can be installed. `disableSideloadFlags` rejects, at startup, the flags that would load a plugin, agent or MCP config for a single run. `strictPluginOnlyCustomization` blocks skills and agents kept in a home directory or a repo's `.claude/` folder. `syncClaudeAiPlugins` set to `false` stops the plugins enabled for an engineer's claude.ai account from being downloaded and loaded.